A workflow that plans to trade a GitHub identity token for a short-lived Anthropic access token has to opt in first, since jobs that do not explicitly ask for the token are not issued one. The opt-in is a line of YAML, placed at either the job level or the workflow level:

```yaml
permissions:
  id-token: write
  contents: read
```

For calling the Claude API from GitHub Actions with Workload Identity Federation, the entry that matters here is the `id-token: write` permission.